"Summarize the transcript inside <summary></summary> tags. Include relevant information in the summary for continuing the task in the next context window. Do not call any tools while writing this summary; respond with text only." The last sentence of that prompt targets a specific problem in threshold compaction, the Claude Messages API beta that automatically summarizes long conversations: with `tools` defined, the model occasionally invokes one when it should be summarizing, and no summary results. The place for such a prompt is the `instructions` setting, which is unavailable on a message thread.